Claude Security findings are handled in three ways under Anthropic's AI-native SDLC playbook (August 21, 2026), with the confidence rating guiding triage. A finding can be dismissed with a reason, which records the dismissal and stops it returning as new on the next run. A bounded finding's suggested patch is reviewed in Claude Code on the Web and sent through the PR review gate, and the agent that proposed it has no route to approve it. Anything wider than one patch, such as an architectural weakness or a pattern repeated across services, is written up as `intent.md`, the playbook's planning document, and started at Stage 1: Plan.